A security architect whose organization runs on Claude Platform on AWS has heard from a peer at another company that a customer-managed encryption key (CMEK) needs an additional value for validation. She can't find one for her own setup and wonders what she has missed.

The reference for the `anthropic_beta_workspaces` data source in the public beta Anthropic Terraform provider explains the difference. The required key configuration, described in the CMEK integration guide, includes a separate value used during key validation, unless the organization is on Claude Platform on AWS. On that platform no separate validation value exists. The organization's own key is validated against the Workspace's own `compartment_id`, the identifier of its encryption compartment, when the key is attached.

The order of her steps follows from this. If her key policy uses the compartment condition, she adds the Workspace's `compartment_id` to the policy first and attaches the key afterwards.